**Is `bedrock` support enough for async tools in AWS GovCloud?**

No. Although `bedrock` is one of four inference providers that offer async tools in self-hosted Claude Managed Agents, alongside `anthropic`, `vertex`, and `foundry`, AWS GovCloud is an exception. Servers using the `gateway` provider, your own model gateway, are the other exception. In either situation, create sessions without the `async_tools` field, which appears as `AsyncTools` in C# and Go and as `asyncTools` in Java and PHP.